Two libraries, `sdk.lib` and `jsoncpp.lib`, are linked into a Zoom Video SDK for Windows project in the Visual Studio setup that the Zoom plugin's Build Errors Guide describes. The folders to search for them are `$(SolutionDir)SDK\lib` and `C:\vcpkg\packages\jsoncpp_x64-windows\lib`. Those folder paths are entered under Linker → General → Additional Library Directories, while the two file names go under Linker → Input → Additional Dependencies.